**Seeing when a branch falls behind**

Knowing that a pull request has fresh commits waiting to be pulled, or how much a branch trails its base, became possible at a glance in Claude Code on December 15, 2026. Version 2.1.348 added both indicators on desktop and on the web. The session types that started showing them were cloud sessions and Remote Control sessions.